**Q: I assume I need to parameterize nearly everything in `deploy-preview.yml` from the riv2025-long-horizon-coding-agent-demo repo, including the buckets and CloudFront settings. Right?**

No, only two values need work. According to LEARNINGS.md in Anthropic's archived riv2025-long-horizon-coding-agent-demo repository, the S3 bucket names, CloudFront domain and distribution ID were already read correctly from `${{ vars.* }}`, which are GitHub Actions repository variables. The region and the CDK stack name were the hardcoded ones.

For the region, LEARNINGS.md recommends replacing `AWS_REGION: us-east-1` with:

```yaml
AWS_REGION: ${{ vars.AWS_REGION }}
```

For the stack, it recommends adding a repository variable called `APP_CDK_STACK_NAME` and passing it in place of the hardcoded `canopy-app-stack`:

```yaml
--stack-name ${{ vars.APP_CDK_STACK_NAME }}
```